Not every acquired contract demands the same effort after a deal closes. A material contract that restricts assignment yet is absent from the purchase agreement's Required Consents schedule still needs consent, with Day 90 of the integration workplan as the recommended limit. A contract that transfers automatically, or under a provision covering affiliates or successors, calls for no contact with the counterparty and is simply tracked. The integration-management skill in the corporate-legal plugin of Anthropic's claude-for-legal calls the first group Tier 2 and the second group Tier 4.